Suppose a request for quote covers three parts and names a material for only two of them. Under the claude-for-manufacturing plugin's intake form contract, the two complete lines are quoted while the third appears as blocked. The `quote-build` skill applies the block to that line alone. What triggers it is a null in the line's `material` field, the value recorded whenever the customer never stated one.